**My Claude-made widget is telling me to "Update Android System WebView." Where do I do that, and should I ask Claude to rewrite the widget?**

Go to Google Play and update Android System WebView there. That is the fix for this notice, so there's no need to ask Claude for a change. The notice "Update the Claude app" is handled the same way: update the Claude app in Google Play. Home screen widgets that Claude makes on Android need the latest version of the Claude app on Android 12 or later, along with Android System WebView 140 or later. The feature is in beta on the Pro, Max and Ultra plans.